**Handover memo: setting up a new team on Claude Platform on AWS**

To whoever takes over platform setup for our Claude Managed Agents teams.

Start with the workspace. You can create it through the API, in the AWS Console, or in the Claude Console if you have the Admin role; updating and archiving follow the same rule. The Claude Console can also register and attach encryption keys. For automation, the Admin API here is limited to workspace, external key, telemetry destination, and Usage and Cost Analytics API routes.

Our builder role owns environments and memory stores. These are its routes and `aws-external-anthropic` actions:

```text
POST   /v1/environments                  CreateEnvironment
GET    /v1/environments                  ListEnvironments
GET    /v1/environments/{id}             GetEnvironment
POST   /v1/environments/{id}             UpdateEnvironment
POST   /v1/environments/{id}/archive     ArchiveEnvironment
DELETE /v1/environments/{id}             DeleteEnvironment
POST   /v1/memory_stores                 CreateMemoryStore
GET    /v1/memory_stores                 ListMemoryStores
GET    /v1/memory_stores/{id}            GetMemoryStore
POST   /v1/memory_stores/{id}            UpdateMemoryStore
POST   /v1/memory_stores/{id}/archive    ArchiveMemoryStore
DELETE /v1/memory_stores/{id}            DeleteMemoryStore
```

Archiving and deleting are separate grants for both resources, so a role may be allowed to archive without being able to delete.

Builders often ask how to inspect an environment's work. `GetEnvironment` already lets them list it at `GET /v1/environments/{id}/work`, open one item at `GET /v1/environments/{id}/work/{work_id}`, and read `GET /v1/environments/{id}/work/stats`. It stops short of `GET /v1/environments/{id}/work/poll`, which belongs to `ProcessEnvironmentWork` and is deliberately missing from the list above.

When you trace builder activity in CloudTrail, search Data events. Every environment and memory store route is logged that way, including creation and deletion.